**Test suites and Claude Code cloud sessions**

A test suite in a GitHub repository gives Claude a way to check its own work during a Claude Code cloud session, which is a Claude Code session that runs on cloud infrastructure instead of on the user's machine. With tests in place, Claude can more easily verify that it has successfully completed a task. In a refactor, for example, the suite lets Claude confirm that existing functionality did not break. Anthropic suggests that users of cloud sessions consider adding a test suite to their repository for this reason.